Real traffic has to wait, and your Anthropic account team needs to hear from you, if the Claude Console doesn't report your bucket as a workspace's case and transcript storage. That covers both an absent entry and one that displays any other value. During setup of Enterprise Frontier Safeguards (EFS), in beta on Claude Models on Google Cloud (Anthropic managed), the entry to read is on the Workspaces page, under **Data retention**, named **Cases, transcripts**.